**I copied `example_policy`, the sample host allowlist for the Anthropic Python SDK's browser toolset. It refuses `localhost:3000`. Is it broken, and can I ship it otherwise?**

The refusal follows from how the sample detects a scheme. It adds `https://` only when the address doesn't already start with something shaped like a scheme:

```py
with_scheme = url if re.match(r"[a-z][a-z0-9+.-]*:", url, re.I) else f"https://{url}"
```

A bare `localhost:3000` matches that pattern, so `localhost` is read as the scheme. It is neither `http` nor `https`, and the policy raises `ToolError`.

Don't ship it as is. A production `url_policy`, the check on each `navigate` address in `browser_toolset_20260801`, needs more than `example_policy` offers: it must parse the address the way a browser reads it, and account for the many spellings that one host or IP address has.